Cache-write multipliers determine what the Claude API charges to store a prompt prefix (the repeated leading part of a request) in the prompt cache. The default 5-minute duration writes at 1.25x the input price, while the 1-hour duration writes at 2x. All current Claude models share those two figures. The multipliers also govern cache misses: under either duration, a request that misses the cache pays the write price on its entire prefix, not the lower read price.